The PGA – Play Golf listing in the Claude marketplace makes a claim about how golfers get better. It allows that "Online tips and videos can help," but says that a lesson with the right coach is "the most effective way to make lasting improvements and play better golf with confidence." The claim is the listing's own, and it accompanies an app for finding and booking PGA of America Golf Professionals.